**First time running an eval to make a Claude app cheaper without losing quality. Can you list every place where I'm supposed to stop?**

There are four stopping rules.

1. **Prompt rounds** end when two consecutive variants fail to beat the incumbent (the current best) beyond the noise band, or at about 3-4 rounds per model.
2. **Effort** cuts stop inside the noise band.
3. **The model×effort walk** across model and effort pairings ends when no unprobed pairing projects under the incumbent's cost and the trigger for extending the walk is quiet.
4. **Overall**, the joint confirm, the closing eval run, decides: ship if it passes its gates, or honestly report the best gated configuration if it fails.

The first two are both judged against the noise band, which is the eval's run-to-run variation.